A brand manager at a regional bank has been asked whether AI-produced company fact sheets clash with the firm's visual identity. She needs the exact typeface and color codes to compare with her style guide.

In the S&P Global plugin's tear-sheet skill (GitHub repository anthropics/financial-services), the component code that builds the Word document sets them as constants:

```javascript
const COLORS = {
  PRIMARY: "1F3864",
  ACCENT: "2E75B6",
  TABLE_HEADER_FILL: "D6E4F0",
  TABLE_ALT_ROW: "F2F2F2",
  TABLE_BORDER: "CCCCCC",
  HEADER_TEXT: "FFFFFF",
  FOOTER_TEXT: "666666",
};

const FONT = "Arial";
```

Text is set in Arial. The navy PRIMARY color fills the header banner and colors section titles, and FOOTER_TEXT colors the two footer lines. The skill calls its style settings "sensible defaults" and lists swapping the color palette and changing the font among common customizations, noting that Calibri is standard at many banks.